Once you have edited Claude's output into the version you wanted, that edit can shape future results too. Paste it into the chat where the test ran, not a new one, introducing it with "This is a better version of it:" and following it with "What would you change about the instructions in the skill in order to do this more reliably?" That is how a hand-improved output turns into better instructions for a skill, the written guidance Claude opens for matching jobs.